An MCP server's authorization server needs to recognize your organization in the grants that Anthropic signs for Claude Managed Agents. You arrange that by registering one URL, in full, and giving your agents access at the same place. The URL looks like `https://identity.anthropic.com/issuers/iss_abcdefghijklmnopqrstuv`, isn't viewable in a browser, and is shared by every `wag` credential you have. Creating such a credential for workload authorization grants (Claude API beta, by request) returns it in the `auth` object next to `type`, `mcp_server_url`, `scope` and `aud_tenant` (`null` when unset). Its field name is `issuer`.